A furniture retailer's finance lead asks what describing catalog photos will cost per thousand images. The developer needs figures for two candidate models.

On the Claude API, the estimate is the image's visual tokens (28×28-pixel patches) multiplied by the model's per-token input price. A 1000x1000 px photo is 1,296 visual tokens on both resolution tiers.

- Claude Haiku 4.5 (standard tier) costs $1 USD per million input tokens, so 1,000 such photos cost about $1.30 USD.
- Claude Opus 5.6 (high-resolution tier) costs $4 USD per million input tokens, so the same photos cost about $5.18 USD.

Photo size changes the result. On Claude Opus 5.6, a 3840x2160 px image is downscaled to 2576x1449 px and costs 4,784 tokens, which puts 1,000 of them at about $19.14 USD. These amounts cover the image input tokens only.